**Why do only some Claude responses include a thinking block?**

*Same settings on every request, adaptive thinking on, but some responses have a thinking block and others don't. Will maxing out effort force one each time?*

It won't, because no effort level guarantees a thinking block. The likeliest explanation for what you see is adaptive thinking itself: in that mode Claude skips thinking on requests it can answer directly, so those responses come back without a block.

The question to ask is whether the requests that skipped thinking needed more reasoning. If they did, raise the effort setting. Whatever level you choose, your code should accept responses from the Claude API that have no thinking block.